Compatibility with Trio was the goal of an early change to Anthropic's Python agent library, known at the time as the Claude Code SDK and today as the Claude Agent SDK. To reach that goal, the library stopped depending on asyncio. The release in which the asyncio dependency was dropped is version 0.0.17.